The Local Falcon MCP server, listed as a plugin in the Claude marketplace, counts review analysis among its capabilities: it analyzes reviews with sentiment and topic breakdowns. Two tools serve this area. One is `listLocalFalconReviewsAnalysisReports`, and the other is `getLocalFalconReviewsAnalysisReport`. The server connects Claude to the user's Local Falcon account.